**Q: How do I archive a webhook on Claude Platform on AWS? I can't find `ArchiveWebhook`.**

You can't find it because the route-to-IAM-action mapping has no archive route for webhooks. Environments, vaults and memory stores each have an `/archive` route with its own action, and webhooks are the exception. The routes for managing a webhook, with the AWS IAM action that authorizes each, are these:

```text
POST   /v1/webhooks        CreateWebhook
GET    /v1/webhooks        ListWebhooks
GET    /v1/webhooks/{id}   GetWebhook
POST   /v1/webhooks/{id}   UpdateWebhook
DELETE /v1/webhooks/{id}   DeleteWebhook
```

To get rid of a webhook, send the `DELETE` request from a principal that has `DeleteWebhook`. Changes to an existing webhook use `POST` on its ID and need `UpdateWebhook`. Regenerating a signing secret is a separate route with a separate action, `RotateWebhookSecret`.